A commerce agent whose writes accept any id, with caps stated in the prompt, differs from the reference in anthropics/commerce-agents. The reference moves those controls into code as seen ids, caps and a lock, and held calls name the gate involved. The commerce-builder command `/review-commerce-agent` lists this conversion in its table and ties it to rules 5–9 and 16 of the commerce-trust-safety skill. The modules involved are the shopping or merchant role's `gates.py` and the state model in `types.py`.